**`validate_archive` and `validate_repository` (Anthropic Rust SDK, beta)**

`validate_archive` and `validate_repository` are the two validation methods on `client.beta().organization().plugin_marketplaces()` in the Anthropic Rust SDK. The first takes `PluginMarketplaceValidateArchiveParams` and sends `POST /v1/organizations/plugin_marketplaces/validate_archive`. The second takes `PluginMarketplaceValidateRepositoryParams` and sends `POST /v1/organizations/plugin_marketplaces/validate_repository`. Awaiting either of these beta calls returns the same type, a `BetaPluginMarketplaceValidationReport`.

```rust
// params: PluginMarketplaceValidateArchiveParams
// returns BetaPluginMarketplaceValidationReport
client.beta().organization().plugin_marketplaces().validate_archive(params).await
```